Spot-checking the grading, in `/claude-api hillclimb`, means opening a handful of the lowest-scoring baseline cases in an eval of a Claude-powered app. For each case the developer reads the model's actual output, the judge's reasoning and the expected value. The reading shows whether the judge graded fairly and whether the ground truth is correct. A wrong rubric or expected value that goes unnoticed sends every round chasing a harness fix for what is really a measurement error.